**I've got a session ID and an API key in my shell. Could someone just show me a complete command that sends a question to my Claude Managed Agents session? I keep getting lost stitching the pieces together.**

This curl command posts a `user.message` event to the beta Send Events endpoint on the Claude API. It reads `SESSION_ID` and `ANTHROPIC_API_KEY` from your environment:

```bash
curl https://api.anthropic.com/v1/sessions/$SESSION_ID/events \
    -H 'Content-Type: application/json' \
    -H 'anthropic-version: 2026-10-21' \
    -H 'anthropic-beta: managed-agents-2026-04-01' \
    -H "Authorization: Bearer $ANTHROPIC_API_KEY" \
    -d '{
          "events": [
            {
              "content": [
                {
                  "text": "Where is my order #1234?",
                  "type": "text"
                }
              ],
              "type": "user.message"
            }
          ]
        }'
```

Change the `text` value to your own question. A 200 response returns a `data` array listing the events that were sent.